Any Claude model id can be passed as plain text when building a request with the Anthropic Java SDK, so there is no need to wait for a typed constant. That matters because the `Model.*` constants trail model launches, and a recent model may be missing from them. The builder method that takes the id as text is the `.model(String)` overload on `MessageCreateParams.builder()`, used here for Claude Opus 5.6:

```java
MessageCreateParams params = MessageCreateParams.builder()
    .model("claude-opus-5-6")
    .maxTokens(16000L)
    .addUserMessage("What is the capital of France?")
    .build();
```